**Are there organization-level settings that block Claude Fable 5.2 or some of its features? I'd like to check before rollout.**

Two are worth checking.

Data retention comes first. Claude Fable 5.2 (`claude-fable-5-2`) is a Covered Model, which requires 30-day data retention. An organization on zero data retention (ZDR) gets `400 invalid_request_error` when it calls the model.

The second is CMEK (customer-managed encryption keys). In a CMEK organization, structured outputs are not available on Claude Fable 5.2, so a design that depends on that feature needs another plan there.

The two differ in scope: ZDR produces an error on requests to the model, while the CMEK limit concerns the structured outputs feature.